**MCP Server Inspector**

The MCP Server Inspector is a built-in tool for testing and debugging the functionality of a Model Context Protocol (MCP) server. Its interface is browser-based. A developer who has built an MCP server with tools using the Python SDK, in order to connect Claude to an external service, can use the inspector to test that server.